The site allowlist and blocklist are the lists that a Team or Enterprise organization uses to manage which websites Claude's browsers are allowed on. They aren't limited to one browser. The same lists govern the Claude in Chrome extension and the built-in browser of Claude Desktop, and the browser in Claude Code is included as well. Anthropic's recommended practice for organizations handling sensitive data is to keep the allowlist restrictive.